How many times did Claude search the web for a given answer? The number matters for cost tracking, because web search on the Claude API is charged in addition to token usage. A Messages API response states the figure in its `usage` object, next to the `input_tokens` and `output_tokens` counts. Open the nested `server_tool_use` object and read `web_search_requests`.

```json
{
  "usage": {
    "input_tokens": 6039,
    "output_tokens": 931,
    "server_tool_use": {"web_search_requests": 1}
  },
  "stop_reason": "end_turn"
}
```